With the `fallbacks` parameter, a request on Claude Platform can be retried on another Claude model. Its use for developers building with Claude Fable 5 (`claude-fable-5` on the Claude API) lies in handling classifier refusals, the cases in which a classifier declines a request. The topic goes by the name "Refusals and fallback".